A sports-league scheduler needs machine-readable fixtures from Claude Sonnet 5.5, but building them takes real reasoning about venues and rest days. The developer currently lets Claude explain itself in prose, then uses a regular expression to fish the JSON out of the reply. The extraction breaks often.

The Claude API lets both needs coexist. `output_config.format`, which shapes the reply as JSON, works with thinking. The text block contains the JSON and nothing else, so thinking is the place where Claude works out the answer.

The scheduler can set `output_config.format`, keep adaptive thinking on, and parse the text block directly. Claude Sonnet 5.5 thinks adaptively by default. To read a summary of the reasoning while debugging, override its `"omitted"` display default:

```json
{"thinking": {"type": "adaptive", "display": "summarized"}}
```